**Beyond models, I'm assuming Claude's dbt plugin also covers things like lineage, macros, sources and seeds. Have I got that right?**

You have, and exposures belong on your list too. The dbt plugin in the Claude marketplace includes `get_lineage` for lineage and `get_all_sources` for sources. Macros get a pair of tools, `get_all_macros` and `get_macro_details`, and exposures get another pair, `get_exposures` and `get_exposure_details`. For seeds, the plugin lists `get_seed_details`. These seven project-discovery tools sit alongside the plugin's model, metric and SQL tools. According to the marketplace listing, helping you understand your dbt project is one of the plugin's aims.